A game studio's tools programmer wants to build a helper that reviews level scripts, using a Claude model inside the studio's AWS account. Her technical director has heard of Claude Sonnet 4.5 and asks for background reading written by AWS itself before the next planning meeting.

AWS introduced Claude Sonnet 4.5 on Amazon Bedrock in a blog post titled "Introducing Claude Sonnet 4.5 in Amazon Bedrock". It answers the director's request because it is AWS's own introduction of that model on Bedrock. The programmer can send this address:

https://aws.amazon.com/blogs/aws/introducing-claude-sonnet-4-5-in-amazon-bedrock-anthropics-most-intelligent-model-best-for-coding-and-complex-agents/

Anthropic lists the post among the additional resources for Claude on Amazon Bedrock's `bedrock-runtime` endpoint, the endpoint that serves the `InvokeModel` and `Converse` APIs. If the meeting turns to cost, the link to add is the Amazon Bedrock pricing page at https://aws.amazon.com/bedrock/pricing/.